**Q: The S&P Global plugin for Claude is one of the ones Anthropic built, isn't it? And what can it produce?**

No, it is partner-built. Anthropic's "Cowork and plugins for finance" announcement lists the S&P Global plugin among those that partners launched themselves, separate from the five finance plugins Anthropic developed. The plugin brings Capital IQ Pro into Claude's context. Its skills include company tear sheets, industry transaction summaries and earnings call previews. Although a partner created it, the S&P Global plugin is found in the same public finance plugin repository as Anthropic's own finance plugins.